Whether a session in Claude Desktop on 3P launches during typing or waits for the first message to be sent depends on its type and the app's version. For a Code session in an already trusted folder on the device, launching during typing is possible from version 19.28495.1. For a task, the minimum is 19.56994.0. Turning on the worktree option or using a corporate launcher keeps a Code session waiting. Launching during typing is known as early start.